The Claude Code deep link handler on macOS opens a `claude-cli://` URL in a terminal emulator that it has detected. Claude Code remembers which terminal hosted your most recent interactive session and uses that one again. The supported terminals are iTerm2, Ghostty, kitty, Alacritty, WezTerm and Terminal.app.